**Q: If the Claude for Manufacturing production report runs overnight and then gets run again, do I end up with two reports? And does the plugin schedule it for me?**

You get one report. The plugin's Chain 3 runs `daily-production-report` overnight so the page exists before anyone asks, and the run is built to be safe unattended. It asks nothing, reports its own gaps, and is idempotent, meaning a re-run rewrites the same report for that production day rather than producing a second one.

Scheduling is not the plugin's job. The trigger belongs to the host, as covered in the plugin's `shared/scheduling.md`. For that reason the skill instructs Claude: "Never tell a user the report has been scheduled."